A freelance consultant has just joined a client's project and wants a quick look at who shares its Workspace. He has a terminal open and an API key in an environment variable, and he has no wish to set up a code project for a single question.

One curl command against the Claude API's List Workspace Members endpoint does the job:

```bash
curl https://api.anthropic.com/v1/organizations/workspaces/$WORKSPACE_ID/members \
    -H 'anthropic-version: 2026-10-21' \
    -H "Authorization: Bearer $ANTHROPIC_API_KEY"
```

He sets `WORKSPACE_ID` to the ID of the Workspace and `ANTHROPIC_API_KEY` to his key. The command sends the key as a bearer token in the `Authorization` header, and that header is in double quotes so the shell expands the variable. The other header sets `anthropic-version` to `2026-10-21`. With no `limit` in the URL, the reply holds a page of up to 20 members, the default.